**Style guide: wording the results that a computer use executor sends to Claude**

With the computer use tool (`computer_toolset_20260801` on the Claude API), your application performs each action and describes the outcome in a `tool_result` block. Four conventions cover its content.

**Successful actions can be a plain string.** The `content` field accepts either a string or a list of content blocks. A click can be answered with `clicked at (640, 220)` and a typing action with `typed: quarterly report`.

**Screenshots are a list holding an image.** A `screenshot` call is answered with an `image` block rather than text. Its `source` has `"type": "base64"`, `"media_type": "image/png"`, and the captured PNG in `data`.

**Failures are short and flagged.** Set `is_error` to `true` and describe the problem briefly. Keep `"toolset_name": "computer"` on the block, because an error result needs it like any other result of the toolset. A failed capture goes back in a user message:

```json
{
  "role": "user",
  "content": [
    {
      "type": "tool_result",
      "tool_use_id": "toolu_01A09q90qw90lq917835lq9",
      "toolset_name": "computer",
      "content": "Error: Failed to capture screenshot. Display may be locked or unavailable.",
      "is_error": true
    }
  ]
}
```

The `tool_use_id` is the `id` of the call that failed, and the text names both the failure and its likely causes.

**Other failures reuse that shape.** When a call's coordinates fall outside the display bounds, or an action fails to run, change only the ID and the message, and make the message say what went wrong. The wording is yours; one possibility is `Error: coordinate (2100, 50) is outside the display.`

One case has fixed wording. If the failed action belongs to a batch (several calls in one turn), the calls after it are not run, and each is answered with the halt text `Not executed: an earlier computer action in this turn failed.`